# Decision guide: which permission mode will a Claude Code background session have?

Background sessions in Claude Code run without an attached terminal and appear as rows in agent view, which is in research preview. A session's permission mode, like its settings, provider, model, and effort, follows from where and how it was dispatched. Find your launch path below.

**Did you send an existing session to the background with `/bg` or `←`?**
The mode doesn't change. A session that you had switched to `acceptEdits` or `auto` is still in that mode after you detach. Choose this path when a conversation is already in the mode you want and should continue unattended.

**Did you run `claude agents` from a shell and dispatch there, or use `claude --bg`?**
The new session starts the way a fresh `claude` session in that directory would start. The exception is an agent view opened with dispatch defaults, meaning flags passed when the view opens, such as:

```bash
claude agents --permission-mode plan
```

**Did you open agent view by pressing `←` in a session and then dispatch a new task?**
Claude Code uses the first of these that applies:

1. The `permissions.defaultMode` setting for the target directory.
2. The mode of the session you came from.

Step 1 has limits. The values `auto` and `bypassPermissions` take effect only from managed settings, a `--settings` file, or `~/.claude/settings.json`. A `defaultMode` in the project's `.claude/settings.json` or `.claude/settings.local.json` is refused when it is more permissive than the mode of the session you left.